**Which ID sits under `sources.*.slack_workspace`?**

*Quick check on `anthropic_beta_claude_tag_slack_workspaces`: the `slack_workspace_id` inside `sources` is Slack's own `T…` workspace ID, right?*

No. In this Anthropic Terraform provider data source, `sources` records the settings level that each workspace setting comes from, and the `slack_workspace` level holds a single read-only string, `slack_workspace_id`, which is the workspace's identifier starting with `slws_`. That shape is the same under `items.sources.instructions`, `items.sources.model` and `items.sources.reply_mode`.

The `slws_` prefix is the one used by the workspace object's own `id`. The mix-up is easy to make, because the data source also has an optional top-level argument named `slack_workspace_id`. That argument takes Slack's identifier, as in the workspace object's `slack.workspace_id`, and not the `id`.